`sandbox.autoAllowBashIfSandboxed` affects how Claude Code approves shell commands that run in its sandbox. Set to `false`, it routes sandboxed commands through the regular permission flow, so the allow rules and the permission mode determine whether Claude Code asks first. Pinning it in managed settings, the administrator-deployed configuration, is worthwhile for two reasons: the default differs between Claude Code versions, and a repository's settings could otherwise change it.

```json
{
  "sandbox": {
    "autoAllowBashIfSandboxed": false
  }
}
```